# Specification: invariants for a Claude conversation store with compaction

This specification covers a history layer for an agent on `claude-fable-5-1` that uses Claude API compaction (beta header `compact-2026-09-04`) and returns thinking blocks. The *compaction block* holds the API's summary, and *kept turns* are the turns after it.

**I-1. Snapshot sent requests.** The store saves the `messages` of each request it sends, and a compaction request reuses one snapshot exactly. Kept turns then begin with Claude's reply to that request. Otherwise the first kept message might repeat the role of the last summarized message, or be a mid-conversation `role: "system"` message, and the API would merge it into the last summarized message.

**I-2. No cleanup before compacting.** Messages are not edited, and `system` and `tools` are not altered, on the way into a compaction request. The prefix check, which tests thinking against the conversation that produced it, also runs on that request and can fail it. What follows a failure is set by `prefix_mismatch_behavior`.

**I-3. Blocks are stored whole.** Serialization preserves every field, including `tool_changes`. An unmodified block makes the API apply the recorded tool changes on each request containing it. A block without the field is accepted, applies nothing, and obliges the caller to state the changes again.

**I-4. Header follows the block.** For conversations whose mid-conversation system messages changed tools, `inline-tools-2026-09-15` is sent on the compaction request, which is what makes the block record `tool_changes`, and on every request that includes the block.

**I-5. Append only.** After a request ordered block, kept turns, `user` message, restating system message, those entries are frozen. New turns are added after the system message.